**Q: What goes in Sealed Safety Data storage versus Safety Case and Transcript storage? And can I empty the second one afterward?**

Your one bucket goes in both. While turning on Enterprise Frontier Safeguards (EFS, in beta) for a workspace on Claude Models on Google Cloud (Anthropic managed), choose the bucket under **Sealed Safety Data storage** in the Claude Console, then choose that same bucket under **Safety Case and Transcript storage**.

The second setting can't be empty at either point. With no bucket selected there, the save fails. After a bucket is saved there, you can't clear the setting for as long as the workspace stays on EFS.